An internal tools team is adding a model dropdown to its agent-building dashboard. They filled it from memory and want to replace the guesses with IDs that will work.

Their dashboard starts sessions in Claude Managed Agents (beta), where a session is an agent instance within an environment. Sessions support these models:

- Fable: `claude-fable-5-2`, `claude-fable-5-1`, `claude-fable-5`
- Mythos: `claude-mythos-5-2`, `claude-mythos-5-1`, `claude-mythos-5`, `claude-mythos-preview`
- Opus: `claude-opus-5-6`, `claude-opus-5-5`, `claude-opus-5`, `claude-opus-4-8`, `claude-opus-4-7`, `claude-opus-4-6`, `claude-opus-4-5-20251101`
- Sonnet: `claude-sonnet-5-6`, `claude-sonnet-5-5`, `claude-sonnet-5`, `claude-sonnet-4-6`
- Haiku: `claude-haiku-5-5`, `claude-haiku-4-5-20251001`

That makes twenty entries. Two of the IDs carry a date suffix, `claude-opus-4-5-20251101` and `claude-haiku-4-5-20251001`, so the team should copy those in full. The other eighteen have no date.